The Agent Skills spec allows six frontmatter fields in a `SKILL.md` file: `name`, `description`, `license`, `compatibility`, `metadata` and `allowed-tools`. Three distribution paths accept only these six: skill uploads to claude.ai, the Skills API, and packaging with the `package_skill.py` script from the anthropics/skills repository on GitHub. Fields that Claude Code adds to the standard, such as `argument-hint` or `context`, fall outside the list and can't be used on any of these paths.